**Why changing the model starts a new trip**

Picking another model in the road trip planner quickstart (anthropics/claude-quickstarts) begins a new trip instead of continuing the current chat. A running Claude Managed Agents session cannot move to a different model or a different vault, so either change requires a fresh session. Updating a credential in a vault the session already holds does work mid-session, with `ant beta:vaults:credentials update`. The dividing line is `sessions.create`, the call at which the model and the vaults are attached.